The attorney brief in the internal-investigation skill of Anthropic's employment-legal plugin (claude-for-legal repository) is given to a non-lawyer whose external response has not had attorney review. It ends with suggested questions for the attorney: whether the response uses the right theory, whether defenses are being preserved, whether an outside firm should take the matter over, and what needs redaction or a privilege log.